An in-house lawyer at a regional grocery chain has finished investigating a complaint against a store manager. Several people now want to hear the outcome, and she does not want to hand each of them the full memo.

The internal-investigation skill in the employment-legal plugin, part of Anthropic's claude-for-legal GitHub repository, has a mode for this. Mode 5 drafts a summary of the investigation for a particular audience. She can start it with the command:

```
/employment-legal:investigation-summary
```

She can also ask in plain words, in the form "draft a summary for [audience]". The skill tells Claude to ask two things first: who the audience is, and what decision or action the summary supports. The answers matter because the skill sets different contents for different readers. An HR reader deciding on discipline gets different material than a board making a governance decision.